Placing one of Anthropic's knowledge-work scores beside a published figure for the same benchmark can mislead, because the run reported in its Claude Platform cost guide had a Claude model grade the deliverables against task rubrics, and absolute scores may not match. The benchmark affected is GDPval, which OpenAI described in the 2025 paper "GDPval: Evaluating AI Model Performance on Real-World Economically Valuable Tasks."